**From 20 messages to 100,000**

About 20 messages used to be the most that one of a user's sessions could send to others on the same machine without the user prompting it. For a Claude Desktop Code tab session the figure was 20, after which it waited for the user to type again before messaging other sessions. Both numbers became 100,000 in Claude Code 2.1.323.